**If I ask Claude in Excel to fill in missing journal entries, how does it know how we allocate revenue?**

It learns patterns from the data already in your workbook and applies them to the new entries. The Claude Academy tutorial on validating an ASC 606 revenue recognition model shows this with September journal entries. Before adding them, Claude in Excel analyzed the existing July and August entries and identified that revenue was split 80% Platform / 12% Support / 8% Services. It then applied the same logic to September, so the new entries followed the established pattern. Those percentages came from that tutorial's workbook. In your own file, Claude works from the patterns in your existing data.